**Help desk ticket: intermittent failures in a C# summarizer that calls Claude**

*Reported:* "Our service uses the Anthropic C# SDK with `Model.ClaudeOpus5_6`, `MaxTokens = 1024` and no other settings. We expected 10 minutes per request, one streaming call died midway, and we don't know what to catch."

*Reply from the platform team:*

On the time limit, 10 minutes is the default for non-streaming requests, with an exception that applies to you. Any `MaxTokens` value below 20,000 brings a shorter default, going down to 30 seconds. You can give the affected call a timeout of its own, where `parameters` is your `MessageCreateParams`:

```csharp
var message = await client
    .WithOptions(options => options with { Timeout = TimeSpan.FromSeconds(42) })
    .Messages.Create(parameters);
```

The SDK is also retrying already. With no configuration it tries a request again up to twice, three attempts overall, after a timeout, a connection error, a 5xx server error, or status 408, 409 or 429.

For the streaming call, check for a gap in the data. Once a stream has begun, 5 minutes of silence makes it fail by default. `StreamIdleTimeout` adjusts that limit, either on the `AnthropicClient` or through `WithOptions`. Use `Timeout.InfiniteTimeSpan` if you want no idle limit.

As for catching, the exception type tells you where the problem lies. `AnthropicApiException` means that the Claude API returned an error response. `AnthropicIOException` means that the SDK couldn't connect to the API. `AnthropicInvalidDataException` means that your code accessed a response property whose data doesn't match the expected type. All of the SDK's exceptions extend `AnthropicException`, so a handler for that type covers them together.